A podcast-production agent has to upload episodes to a hosting service that offers a command-line tool and a plain HTTP API, but no MCP (Model Context Protocol) server. The developer's stopgap is pasting the key into the system prompt, where it persists in the session's event history.

In Claude Managed Agents, the fit is an `environment_variable` credential in a vault, the credential store. It suits any service that authenticates through an environment variable: CLIs, SDKs, or direct `curl` calls from the `bash` tool. One condition matters: the client must send the secret verbatim in the request. The sandbox holds only a placeholder, which is replaced with the real value as the request leaves. Substitution covers headers and body, never the URL path. He sets `secret_name` to the variable that the hosting tool reads. Self-hosted sandboxes don't yet support this credential type.